**Type checking both `.py` and `.pyi` files in Claude Code**

Some Python projects contain `.pyi` stub files alongside their `.py` files, and a Claude Code user may want both kinds covered. One plugin in the Claude marketplace states support for the two extensions, and it offers error detection, code intelligence and type checking in real time whatever the size of the project. That plugin is Pyright LSP, which integrates Microsoft's static type checker Pyright.